**I don't want to touch SSE events. Can Python just give me Claude's text as it's written?**

*All the event names scare me a little. I only need the words on screen while they're being generated.*

The Anthropic Python SDK covers that case. Open the request with `client.messages.stream(...)` in a `with` block and iterate over `stream.text_stream`, which yields the reply's text piece by piece:

```python
import anthropic

client = anthropic.Anthropic()

with client.messages.stream(
    model="claude-opus-5-6",
    messages=[{"role": "user", "content": "Hello"}],
    max_tokens=256,
) as stream:
    for text in stream.text_stream:
        print(text, end="", flush=True)
```

This asks `claude-opus-5-6` for up to 256 tokens. In the `print` call, `end=""` keeps the pieces on one continuous line and `flush=True` pushes each to the screen right away. No server-sent event parsing appears in your code.